The output of the marketing-claims-review skill, in Anthropic's claude-for-legal product-legal plugin, includes a "Substantiation needed before ship" table listing each claim, the data needed and who supplies it: PM, data team or engineering. It also includes a citation check. This warns that any cited FTC rules, NAD decisions, state UDAP statutes, sector regulations or platform policies were generated by an AI model and not verified against a primary source. It says to verify them with a legal research tool such as Westlaw or CourtListener, starting with `verify`-tagged citations because they carry higher fabrication risk.